Kenji runs the platform for an online coding school. Each student session spins up a fresh container, hundreds a day, and every one needs its own address that is kept separate from the others. Creating those addresses by hand is impossible at that pace.

The Ngrok Agent Skills plugin in the Claude marketplace has a skill aimed at this pattern, called provision-sandbox-access. It gives every sandbox, container, device or tenant its own isolated ngrok endpoint. Two details match what Kenji needs. The endpoints are per workload and isolated, so each container gets one to itself. They are also provisioned programmatically at runtime from a control plane, so software creates them while the system runs. The same skill applies where the units are devices or tenants instead of student containers.